**`context.arguments` in an MCP completion request**

`context.arguments` is the part of a Model Context Protocol (MCP) `completion/complete` request that carries parameter values which have already been resolved. It matters when a resource template, a URI with placeholders, has more than one parameter. In that case the client should send the resolved values so that the server can narrow what it suggests. For `travel://flights/{origin}/{destination}`, a user who picked `JFK` as the origin and typed "Bar" for `destination` leads the client to send:

```json
"context": {
  "arguments": {
    "origin": "JFK"
  }
}
```

The travel server then answers with `BCN` (Barcelona) and `BGI` (Barbados), since both have flights from JFK.